A nurse reviewer has a request she can neither approve nor refuse yet, because parts of the record are missing. Past letters that only asked for more information brought back the wrong paperwork, and she wants this one to say what to send.

Her plan uses the Prior Authorization Review skill from Anthropic's anthropics/healthcare GitHub repository. In that skill, a request left pending while more documentation is requested is "pended". The Decision & Notification subskill tells Claude to make pend requests actionable, meaning the provider can act on them directly. The instruction reads: "Specify exact documents, dates, details needed".

So the drafted request should name each document wanted, the relevant dates, and the details required. The subskill's quality checklist repeats the point, requiring specific documentation requests for pended cases before it completes. The nurse reviews the draft before the decision becomes final.